**Removing `tools.custom.permission_policy`**

According to the Anthropic Terraform provider's documentation for `anthropic_beta_bedrock_agent`, removing a custom tool's `permission_policy` resets it to the default, `always_allow`, except on Amazon Bedrock. On Amazon Bedrock, removing it keeps the current value, but editing or moving the list entry can reset it. The resource describes a Managed Agents agent on Amazon Bedrock, so the exception is the case that applies to it.